The Founder's Playbook, Anthropic's guide for AI-native startups, names two goals for the MVP (minimum viable product) stage beyond getting a working product to users. One is moving fast without accruing the type of technical debt that compounds. The other is investing in persistent context from day one. The guide warns that founders who skip specs, architectural decisions and context files such as CLAUDE.md, the project-level instruction file for Claude Code, hit a predictable wall: every new session requires re-explaining the codebase, and AI-generated changes drift from the original vision.